Shared process or separate containers is the basic layout choice for self-hosted Claude Managed Agents sandboxes. If polling the work queue and running tools together in one process is acceptable, `EnvironmentWorker.run()` covers both jobs. If every session should get a new container, write a small orchestrator around the mid-level work poller and launch one container per yielded `work` item. Then pick what the container runs at startup. With memory stores attached to the session, `EnvironmentWorker(...).handle_item()` is mandatory; without them, `ant beta:worker run` is also a valid entrypoint.